A code-snippet helper for web developers runs on Claude Fable 5, and users report that it seems unaware of framework releases from mid-2026. The maintainer suspects the prompt.

The knowledge cutoff is a likelier cause. A reliable knowledge cutoff is the date through which a model's knowledge is most extensive and reliable. For Claude Fable 5 it is January 2026, and its training data cutoff is January 2026 as well, even though the model was released on June 9, 2026.

Other models reach later. Claude Fable 5.2 and Claude Haiku 5.5 have a reliable knowledge cutoff of June 2026, while Claude Opus 5.6 and Claude Sonnet 5.6 have October 2026. For releases through June, any of the four is a candidate; for later 2026 releases up to October, Claude Opus 5.6 or Claude Sonnet 5.6 fits.